**Seeing which MCP tools a refresh changed**

To find out which tools appeared or disappeared after refreshing MCP (Model Context Protocol) servers in the TypeScript Agent SDK, look at two string arrays on each server's entry. New tool names are in `added`, and dropped ones are in `removed`. The number of tools that server now offers is in `toolCount`. When a refresh fails or a server is unavailable, the reason is in the `error` string. Those four fields may be absent, while `server` always identifies the entry. The entries make up `RefreshMcpToolsOutput`, the result of the `RefreshMcpTools` tool.